Opening a folder as a project, with each of its data files treated as a table, is how the Supersql app works according to the Claude marketplace listing. That SQL and database client runs on Mac, iPhone and iPad and supports Postgres, SQLite, DuckDB and data files. Within the Supersql plugin, the skill that describes the app is supersql-app.